**Onboarding note: what to know before your first week on our Claude Managed Agents client**

Welcome to the team. These four points cover the questions that new engineers ask most about the session event stream.

Start with the names. Event types use dot notation and are grouped by namespace. The `span` group marks activity behind the conversation: `span.model_request_start` and `span.model_request_end` bracket one model inference. In outcome-oriented sessions, `span.outcome_evaluation_start`, `span.outcome_evaluation_ongoing` and `span.outcome_evaluation_end` show the grader's progress.

You will not find reasoning text in `agent.thinking`. That event only signals that the agent is thinking, so we use it for a spinner. Text for the user comes in `agent.message`. When you see `agent.thread_context_compacted`, the conversation context was compacted.

Our code produces only one of the three kinds of tool result. A built-in tool, meaning one from `agent_toolset_20260401`, reports through `agent.tool_result`, and an MCP tool reports through `agent.mcp_tool_result`. We read both. A custom tool's result goes the other way: our client sends it as `user.custom_tool_result`.

That duty affects how you read `session.status_idle`. The agent may have finished and be waiting for a `user.message`. It may instead be blocked until we send a `user.custom_tool_result` or a `user.tool_confirmation`, or it may be paused because the session reached its budget cap. Check the attached `stop_reason` before you tell a user the job is done. Missing idle events prove nothing either, since with async tools a call can be waiting on us while no idle event is sent.